**`CLAUDE_CODE_DISABLE_BACKGROUND_TASKS`**

`CLAUDE_CODE_DISABLE_BACKGROUND_TASKS` is a Claude Code environment variable. Set to `1`, it makes Claude wait for subagents to finish before it continues, and it can be used instead of turning fork mode off. Its effect reaches beyond subagents: background commands are off too, and **Ctrl+B** doesn't move anything to the background.